A marketer who has a goal but no structured, executable plan needs a brief that sets out objectives, audience, messaging, channel strategy, a content calendar, and success metrics. The same need arises ahead of a product launch, a lead-generation push, or an awareness campaign, and whenever content has to be scheduled week by week with its dependencies shown. Anthropic addresses these cases with campaign-plan, a skill in the Marketing plugin, published in the GitHub repository anthropics/knowledge-work-plugins at `marketing/skills/campaign-plan/SKILL.md`.